Before a scheduled reviewer can follow up on earlier findings, it needs a full baseline. The Claude Cookbook's scheduled repository reviewer, written with the Claude Agent SDK for Python, gets one by leaving the `resume` option as `None` on its first run. The agent then covers the entire repository, replies in the first-review schema, and finishes with a verdict and finding ids. That run's `session_id` is what the following cycle passes in to continue. The recipe calls this unresumed first pass the cold review.

```python
# None on a cold run, and the persisted session id on a follow-up.
resume=resume_session_id,
```